Gene expression, cell multiplexing, and CRISPR screening analyses on the 10x Cloud Analysis platform can be driven from a chat with Claude. What the researcher asks for in conversation becomes an action on that platform, which streamlines the workflow. The translation from request to action is the job of the 10x Genomics extension, a desktop extension for the Claude Desktop App.